Partial camera views, occlusions, changing heat and people talking in the middle of an action make a kitchen ambiguous for an AI model. One company's requirement was a model able to reason through all of this without hallucinating or over-correcting, while keeping a whole cooking session in memory. After comparing several AI models, that company, Gambit Robotics, selected Claude, and Anthropic's case study says reasoning, context and tone decided the choice.